# How to render participant video with the Zoom Video SDK on the web

The `build-zoom-video-sdk-app` skill, part of the partner-built Zoom plugin in the anthropics/knowledge-work-plugins repository, describes the Zoom Video SDK as event-driven. An app has to listen for SDK events and render videos according to what those events report. In the code below, `client` is the SDK client that has already joined a session, `stream` is the media stream obtained from it after the join, and `container` is a DOM node.

**Step 1: use the right method.** The skill says to call `attachVideo()`, not `renderVideo()`. The call returns an element, which the app appends to the DOM, and `detachVideo()` undoes the attachment when the video is no longer needed.

```javascript
import { VideoQuality } from '@zoom/videosdk';

await stream.startVideo();
const element = await stream.attachVideo(userId, VideoQuality.Video_360P);
container.appendChild(element);

await stream.detachVideo(userId);
```

**Step 2: follow other people's cameras.** The `peer-video-state-change` event fires when another participant's video turns on or off. Its payload carries `action` and `userId`. An `action` of `'Start'` means attach and append, and any other value means detach.

```javascript
client.on('peer-video-state-change', async (payload) => {
  const { action, userId } = payload;
  if (action === 'Start') {
    const el = await stream.attachVideo(userId, VideoQuality.Video_360P);
    container.appendChild(el);
  } else {
    await stream.detachVideo(userId);
  }
});
```

**Step 3: follow arrivals and departures.** Two more events are listed as required. On `user-added` the app checks `bVideoOn`, and on `user-removed` it detaches the video of the person who left.

```javascript
client.on('user-added', (payload) => { /* check bVideoOn */ });
client.on('user-removed', (payload) => { stream.detachVideo(payload.userId); });
```